**Q: A customer accepted a smaller scope. My understanding is that `crm-autopilot` proposes a new deal amount but won't write it on Salesforce. Correct?**

Correct. The amount check in `crm-autopilot`, a skill in Anthropic's small-business plugin, flags a deal when the latest email or meeting mentions a different deal size. Evidence can be explicit revised pricing in a pricing email, expanded scope in a meeting, or reduced scope that the customer accepted, as in your case. The skill tells Claude to propose an updated amount, shown as current → proposed, for HubSpot's `amount` field. On Salesforce, the `Amount` field on `Opportunity` is flag only and is never written.